A used-bookshop chain wants to see whether a small or a large model writes better shelf blurbs. Its test harness uses the OpenAI Python SDK, and the developer wonders whether some Claude models will need a separate client before they can join the comparison.

None will. OpenAI SDK compatibility, Anthropic's layer for calling Claude from an official OpenAI SDK, is available on every Claude model through the Messages API on the Claude API. With the base URL and a Developer API key in place, only the model name varies:

```python
import os
from openai import OpenAI

client = OpenAI(
    api_key=os.environ.get("ANTHROPIC_API_KEY"),
    base_url="https://api.anthropic.com/v1/",
)
for name in ["claude-haiku-5-5", "claude-sonnet-5-6", "claude-opus-5-6"]:
    response = client.chat.completions.create(
        model=name,
        messages=[{"role": "user", "content": "Write a shelf blurb for a sea novel."}],
    )
    print(name, response.choices[0].message.content)
```

The layer is not considered a long-term or production-ready solution for most use cases. The native Claude API offers the full feature set, including prompt caching and citations.